Fitting a research briefing onto one page calls for a fixed layout. One such layout opens with the topic, date and audience, then moves through Bottom Line, Key Findings, Implications, Recommended Actions, and Risks & Considerations, and ends with two footer lines:

```
Sources: [Brief citation list]
Contact: [Who to reach out to for questions]
```

This is the one-page format that the executive-briefing skill in Anthropic's GitHub repository anthropics/claude-agent-sdk-demos says to always follow when creating executive briefings.